A lecturer running a programming lab wants her students to get help reading and editing their assignment files, but she does not want the assistant running commands or fetching web pages during the exercise. Claude Code 2.1.248 added the `--restricted` flag for a narrowed session like this. She can start it either way:

```bash
claude --restricted
CLAUDE_CODE_RESTRICTED=1 claude
```

Restricted mode removes the built-in tools that run commands or code, along with `WebFetch`, unless a tool is named in `--tools`. File tools stay inside the working directory, so work is limited to the assignment folder where the session starts. The mode refuses `bypassPermissions`, and it ignores user, project and local settings files, which means a settings file that a student drops into the project has no effect.